**The `amount` field of `usage.list_cost`**

`list_cost.amount` in the Managed Agents beta API is an integer string denominated in cents. It is neither a number type nor a dollar figure, so it needs both a conversion and a division before display. An `amount` of "250" means $2.50. The same helper works for the `usage.list_cost` of a session and of a thread in the Python SDK:

```python
def dollars(list_cost):
    return float(list_cost.amount) / 100  # amount is an integer string in cents
```